**What are the exact tool names the MyChatBot connector gives Claude for building an agent, loading knowledge and doing outreach?**

For setup and knowledge, the MyChatBot connector's tools include these five:

```
build_assistant
create_faq_knowledge_base
create_product_feed_integration
create_products_integration
create_website_widget
```

Outreach has three tools that share the `immediate_outreach_` prefix:

```
immediate_outreach_create
immediate_outreach_preview_audience
immediate_outreach_update_status
```

Two of the names look alike but are separate tools: `create_product_feed_integration` and `create_products_integration`. The connector is used to build and run a MyChatBot AI sales agent from a Claude chat, and MyChatBot's listing says Claude previews who outreach will reach and waits for your approval before anything sends.